**Locking down a runner process under systemd**

To restrict a Claude Code self-hosted runner on a Linux VM that uses the public beta Agent Proxy, limit its privileges, sockets, system calls and file systems in the unit file. Privileges are covered by `NoNewPrivileges=yes` and an empty `CapabilityBoundingSet=`, sockets by `RestrictAddressFamilies=AF_UNIX AF_INET AF_INET6 AF_NETLINK`, and file systems by `TemporaryFileSystem=/run:ro` and `PrivateTmp=yes`. For system calls:

```ini
SystemCallFilter=~@keyring io_uring_setup io_uring_enter io_uring_register
SystemCallErrorNumber=EPERM
SystemCallArchitectures=native
```

Stopping uses `KillMode=mixed` and `TimeoutStopSec=90`, a number to fit to the runner's shutdown timing. The example `claude-runner.service` for x86-64 Debian or Ubuntu contains them all.